**Two containers past the free hours**

One dollar is what an organization pays when two sandbox containers each run for ten hours after its monthly free usage is spent: 2 × 10 × $0.05 USD. The free usage amounts to 1,550 hours per organization per month, and very short runs are subject to a 5-minute minimum. These terms make up the time-based pricing of the Claude API's code execution tool. They apply only to requests that contain neither `web_search_20260209` nor `web_fetch_20260209` (or later versions), since those tools make code execution free beyond tokens.